**I changed one sentence of my system prompt and the score wiggled. Progress?**

*Trying to decide whether edits like that deserve a round in my Claude app's eval hill-climbing.*

Probably not one you can measure. Every eval has a noise floor, the amount scores move between runs with nothing changed, and a reworded line is too small a change to stand out above it. The example plan for `/claude-api hillclimb` therefore spends rounds only on bigger moves, such as a new rule or a rewritten section.

That plan also uses its early rounds to try different levers: tool descriptions, the system prompt and `effort`. The goal there is to find the headroom, meaning the place where the score still has room to move, before committing more rounds to one area.